**Q: I get the idea of having Claude draft an article and then clean it up in a second request. What would that second prompt look like?**

In this two-step chain, the first request carries your original prompt with all its constraints, and the second asks Claude for a focused revision of the draft. For a technical article, the revision prompt can read:

```
Revise the article provided below. Follow these steps to rewrite the article: 1. Identify any location where the text identifies the author as an AI and remove them 2. Find and remove all emojis 3. Locate any cringey writing and replace it with text that would be written by a technical writer
```

The draft from the first request goes below these instructions. Each numbered step targets one problem: AI self-references, emojis, and tone.